**Meeting minutes: pilot of the claude.ai project tag endpoints**

**1. Credentials.** Dana reported that the endpoints are in beta (header `ce-project-tags-2026-10-09`) and that requests use an Admin API key. The pilot will add a second Claude organization linked under the same parent. Agreed: that organization needs its own Admin API key.

**2. Unfamiliar IDs in responses.** Ravi asked about values beginning with `chan_`. Dana explained that claude.ai has two kinds of project: classic projects and projects in the new projects experience. For the latter, the response field `claude_project_id` contains the project's `chan_` ID. No fix is needed.

**3. Activity listings.** The pilot collects IDs from the Claude Enterprise Analytics API, which is turned on and called with the `read:analytics` scope. Lena noted that the two kinds are listed separately. Classic projects come from Get Chat Project Usage and appear if they had chat activity in the period asked for. Projects in the new experience come from `GET /v1/organizations/analytics/projects` and appear if they had activity in that period. Action: Lena to merge both results.

**4. Archived projects.** Ravi proposed dropping archived classic projects from the tracking sheet. Deferred. An upgrade archives the classic project and creates a distinct project with its own ID in the new projects experience, so an archived entry might have an upgraded counterpart. Either ID can be used with the tag endpoints, but new work runs in the upgraded project. Action: Ravi to ask owners which archived projects were upgraded.

**5. Classic projects with no ID found.** Three remain. Agreed: a person who can edit each project will tag it in claude.ai. Action: Dana to contact the editors.